Consider a service that sends the Claude API a request with `max_tokens: 0` to warm the prompt cache, then adds thinking type `"enabled"` and a `budget_tokens` value to that request for Claude Haiku 4.5. The result is a 400 error. A zero `max_tokens` is not accepted alongside that thinking type, which rules out cache pre-warming whenever a request uses the deprecated extended thinking setting.